**What is an "engagement" column for?**

*A colleague's hill-climbing status table for a Claude agent has a column next to the score labelled engagement. I've never tracked one. What goes in it, and how do I read it?*

It holds a leading indicator of whether the mechanism you're tuning fired: how often the agent wrote to memory, called the tool, or produced the artifact. It stays separate from the score so that "did the mechanism engage" and "did it help" get separate answers.

Read the two columns together. Suppose you edit a prompt so the agent produces a report file more often, and the score moves while the file rate stays put. Noise or a harness artifact is the probable cause. Work out which of the two it is before adding another change on top.